`agent`, `environment_id` and `vault_ids` are three neighboring keys in the Field monitor deployment for Claude Managed Agents. `agent` points at the agent definition with the relative path `"./agent.md"`. `environment_id` points at the environment with the relative path `"./environment.yaml"`. `vault_ids` is an empty list, so the deployment names no vaults.

```yaml
agent: "./agent.md"
environment_id: "./environment.yaml"
vault_ids: []
```